**Q: The Claude Compliance API feed shows a field named `oauth_client_secret_id`. Is my app's actual client secret being exposed there?**

No. The `oauth_client_secret_id` value is a tagged ID that identifies the secret. It is not the secret itself.

You will find it on two activity types returned by `GET /v1/compliance/activities`: `platform_oauth_app_client_secret_created` and `platform_oauth_app_client_secret_revoked`. On the first it identifies the new client secret, and on the second it identifies the revoked one. Both activities also carry `oauth_app_id`, the tagged ID of the OAuth app that the secret belongs or belonged to. Together the two fields tell you which secret was created or revoked and for which app.